# Decision Guide: Which Optional Parts Does Your Claude Plugin Need?

A Claude plugin can bundle an MCP connector (access to your product), skills (your workflows, taught to Claude), commands, agents, and interactive UI in any combination. Since a connector-only or skills-only plugin already counts as complete, each addition should answer a specific need. These questions sort them out.

**Can Claude already use your product directly through a public API or CLI?**
If it can, you can omit the MCP connector. Write skills that teach Claude that API or CLI, and ship those.

**Is there a task people start on purpose instead of describing in their own words?**
Add a command. Commands are named actions that the person runs, such as `/your-plugin:weekly-report`.

**Would part of a task go better in the hands of a specialist?**
Add an agent, which is a specialist that Claude can delegate part of a task to. Check where your users work first. Cowork and Claude Code run agents. Chat skips them, except in a conversation with the unified Claude experience.

**Do people need to fill something in or look at something visual?**
Add an MCP App, which is interactive UI such as a form or a chart shown inside the conversation. The connector is what shows it.

| Need | Piece | Who starts or shows it |
|---|---|---|
| Deliberate, named task | Command | The person runs it |
| Delegated subtask | Agent | Claude delegates to it |
| Form or chart in the conversation | MCP App | The connector shows it |

Commands, agents, and MCP Apps are all optional.